**Upgrading from Claude Opus 4.7 to Claude Opus 5.5 next sprint. Do I need to swap out the medicine dosing text in our system prompt?**

No swap is needed for that move. The medication dosing block, the system prompt text that has Claude take a child's over-the-counter dose from the product's label, has one shared version covering nine models: Claude Opus 4.6, Claude Opus 4.7, Claude Opus 4.8, Claude Opus 5, Claude Opus 5.5, Claude Sonnet 5, Claude Sonnet 5.5, Claude Fable 5 and Claude Fable 5.1.

Check again if your application later calls a model outside that list. Claude Sonnet 5.6, Claude Haiku 5.5, Claude Sonnet 4.6 and Claude Haiku 4.5 each have their own text, as do Claude Opus 5.6 and Claude Fable 5.2. Copy the called model's block exactly as written.